To bring more repositories under Claude Code Review once setup is done, an admin picks them in a dialog and confirms with a button showing the count, such as **Add 2 repositories**. If the organization had none before, a further dialog, **Choose what Claude does on these repositories**, appears, and clicking its **Turn on** or **Done** button leaves Code Review on. The picker is the **Add a repository** dialog, opened with **Add** above the **Repositories** table on the Claude Ship page of Organization settings on claude.ai.